An electrician has a short gap between jobs and wants his quote follow-ups automated. If explaining the routine takes the whole break, he will drop the idea.

Anthropic's Small Business plugin sets a limit in its `build-agent` skill: Claude asks three to five questions, maximum, before showing a draft. The skill's capture guide reasons that an owner who wanted to save two hours a week will not spend forty minutes specifying a skill. It adds that a wrong draft is easier to correct than a blank page, and that the correction produces better information than the question would have. The guide suggests this wording for the switch from asking to drafting:

```
That's enough to build a first version. Let me draft it and you tell me what's
wrong — faster than me guessing at more questions.
```

The electrician then marks what is wrong in a first version.